Salesforce in Claude comes with two conditions on what a user can do with it. First, everything the plugin does stays within the user's existing Salesforce permissions. Second, the plugin's prebuilt skills are not guaranteed as a full set: which of them are available depends on the Salesforce licenses held.